**Base44 connector for Claude: stated capabilities compared with listed tools**

The claude.com marketplace entry for the Base44 connector, tagged "Build and manage Base44 apps", explains the connector in two ways. One is a short prose description, which says that users can create, edit and manage Base44 apps directly from Claude. The other is a list of five tool names. The listing gives the names without per-tool descriptions, so the pairings below rest only on the wording of each name.

| Capability stated in the listing | Tool whose name is closest |
|---|---|
| Create an app: the user describes what to build, and Base44 generates a full-stack project | `create_base44_app` |
| Edit apps and iterate on existing projects | `edit_base44_app` |
| Manage apps | `list_user_apps` |
| Update entity schemas | `list_entity_schemas` |
| Query the app's data | `query_entities` |

For the first row, the listing specifies what the generated project contains: data models, backend logic and a working UI.

The fourth row is the loosest match. An entity schema is a definition of the structure of a kind of data record. The listing says that users can update entity schemas, while the only tool name containing "schemas" begins with "list". Which tool carries out a schema update is not stated in the listing.

Counting by prefix, the five tools include one "create" tool, one "edit" tool, two "list" tools and one "query" tool. Querying data, updating schemas and iterating on projects can all be done, in the listing's words, "without ever leaving Claude."